`how-we-claude-code/phase-1-exploration/PROMPT.MD`, a file in Anthropic's GitHub repository anthropics/cwc-workshops, is the phase 1 exploration prompt of the "How We Claude Code" workshop. It consists of a single sentence. The user opens with "I want to build a bill-splitting app" and asks Claude for help turning that idea into a spec, meaning a written product specification. Phase 1 ships as this prompt only, so readers run it themselves to reproduce the spec. The workshop's README labels it a sample that is not maintained and not accepting contributions.